Weekly and monthly counts in the Claude Enterprise Analytics API can list one user under chat or Cowork and also under Chat and Cowork unified, the experience that brings Cowork's features into claude.ai chat. It is enough for the window to contain activity of both kinds, and the two kinds do not have to fall on the same day. A window that spans the date the user started using Chat and Cowork unified is one example.